Who pays when an engineer asks @Claude for help in a shared Slack channel? The cost does not land on that engineer's seat. It comes out of a usage balance held by the Claude organization, which is capped by a spend limit. This is the billing arrangement for channel work done by Claude Tag, as described in the On-Call Kit's TAG-SETUP.md.